After reading that Amazon Bedrock's `bedrock-mantle` endpoint lacks Agent Skills, the MCP connector and server-side tools, a developer at an architecture firm concludes that agents are off the table on Bedrock and starts shelving a plan for a drawing-review agent.

That conclusion goes too far. Claude Managed Agents is available on Amazon Bedrock, and it is a separate offering with its own endpoint, client, setup and permission policy defaults. The list of features missing from `bedrock-mantle` does not describe it. What differs for Claude Managed Agents on Amazon Bedrock is listed separately.

Regions are also separate. The region and endpoint-type listing for the Messages API does not apply to Claude Managed Agents, which has its own set of AWS regions. The developer should follow the Claude Managed Agents for Amazon Bedrock guide for client and setup.